**Q: I'm playing with the browser tools in the Claude platform's beta Messages API, and I'm curious how a click knows where to land. Is it pixels, elements, something else?**

It can be either of the first two. The type that says where to act is `BetaBrowserClickTarget`, and it takes one of two forms. `BetaBrowserCoordinateTarget` is a viewport coordinate, marked with `type: "coordinate"` and located by `x` and `y` in viewport pixels. `BetaBrowserRefTarget` is an element reference, marked with `type: "ref"`, whose `ref` string was returned by a prior `read_page` or `find` result. The `type` field tells the two apart:

```json
{ "type": "coordinate", "x": 120, "y": 300 }
```

```json
{ "type": "ref", "ref": "ref_7" }
```